# Push or webhook? Choosing a delivery mode in the MCP Events extension

The Events extension to the Model Context Protocol (SEP-3415, created 2026-10-05, status Final) lets a client subscribe to things that happen in an upstream system. It defines three delivery modes, poll, push and webhook, which a server advertises per event type. None is mandatory.

**Choose push if the client can hold a connection open.** Push uses `events/stream`, a long-lived request that delivers events as notifications. Every event notification has a `cursor` field, an opaque marker of where the subscription stands after that event. The client remembers the newest cursor for each subscription and presents it when reconnecting. Event types that cannot replay may arrive with `cursor: null`.

**Choose webhook if the server is remote and neither a standing connection nor frequent polling is practical.** The client names a callback URL and the server POSTs events to it. Since the server must learn that address, webhook is the only mode with an explicit subscribe step, `events/subscribe`. Poll and push need no such call.

**Choose webhook with a forward proxy if the client should not be the receiver.** The callback URL can belong to something else. A common arrangement has a proxy accept the server's POSTs and hand the events on to clients by poll or push.

Webhooks carry one obligation: each subscription has a time to live (TTL). The client proposes a lifetime, the server grants one, and the subscription expires if the client stops refreshing ahead of the granted expiry. Servers use the TTL to control resources. Short grants let subscriptions stay in memory until expiry clears them, whereas long or no-expiry grants leave durability and cleanup to the server.